In the Claude Messages API, `output_config` takes an object whose `effort` key names the effort level, which sets how many tokens Claude spends on the response. With the Python SDK it is passed to `client.messages.create` next to `model`, `max_tokens` and `messages`:

```python
import anthropic

client = anthropic.Anthropic()
prompt = "Should a team of 6 engineers split a monolith into microservices?"

response = client.messages.create(
    model="claude-opus-5-6",
    max_tokens=16000,
    output_config={"effort": "high"},
    messages=[{"role": "user", "content": prompt}],
)
```

This request runs claude-opus-5-6 at `high`. The available levels differ by model, so the value must be one that the chosen model supports.